**Suggest patches** is the Claude Security plugin job that turns scan findings into fixes. Run `/claude-security` in Claude Code after a scan, pick it, and choose which findings to address. Reviewed patches are written to the report's `patches/` folder. They aren't applied automatically. Read each patch's note, and for the ones you accept, run `git apply` from your shell at the root of your repository, putting each patch in its own pull request.